**Q: I've built automations in other tools, and the painful part is always finding out they fail after launch. How does Claude handle automations in Softr?**

Softr calls these automations workflows, and the Softr connector lets Claude build them in your workspace as multi-step sequences with triggers, actions and branching logic. On your concern, Claude can test each step against real data, and the workflow is published when it works. Softr's Claude marketplace listing puts the order as build, test, then publish, so checking happens step by step before the automation goes out.